**Q: I figured every key in a Claude Code mod's message `style` takes the same properties. Can I put a background on `Heading` or tilt a tool row?**

Neither is available, because the keys in the `style` object passed to `$.theme.set` accept different sets:

* `Text` and `Heading`: text properties only, such as `color`, `fontSize`, and `italic`
* `UserMessage` and `AssistantMessage`: text properties, box properties such as `backgroundColor` and `radius`, and `rotate`, which tilts a message
* `ToolUse`, a tool call's row: `color`, `fontFamily`, and box properties

A background is a box property, so `Heading` can't have one, and `ToolUse` has no `rotate`. A tool row can take a background:

```javascript
const style = { ToolUse: { fontFamily: ['mono'], backgroundColor: '#e9e9ec' } }
```

Styles apply in the Desktop app's Code tab with Claude Code v2.1.329 or later.